**Choosing sites for fetching and sites for searching**

For fetching, ask which sites the agent truly needs, because a requested URL can deliver data to its destination. For searching, ask which sites you trust to be accurate, because results bring text from those pages to the agent; be aware that this choice does not hide the query from the search provider. In Claude Managed Agents (beta), both answers are recorded per tool, on `web_fetch` and on `web_search`, in `allowed_domains` (`allowedDomains` for Java and PHP, `AllowedDomains` for C# and Go).